**`default_header`, `ANTHROPIC_CUSTOM_HEADERS` and the credential search (Anthropic Rust SDK)**

The builder's `default_header` method and the `ANTHROPIC_CUSTOM_HEADERS` environment variable both set headers in the Anthropic Rust SDK, and three header names change how authentication works: `authorization`, `api-key` and `x-api-key`. If any of them is set by either route, `build` skips its credential search, so the profile named by `ANTHROPIC_PROFILE`, a workload identity and the active profile are not consulted. The base URL of a profile is then left unused as well.